An OIDC identity provider that cannot be reached from the public internet can still be registered for Anthropic's Workload Identity Federation by uploading its key set as `{"type": "inline", "keys": [...]}`. If you want to name the JWKS endpoint directly, send `{"type": "explicit_url", "url": "..."}`. When the issuer URL serves `/.well-known/openid-configuration`, choose `{"type": "discovery"}`. Whichever object matches the provider goes in the `jwks` field of the federation issuer created through the Admin API.